**Commands and Skills in the Design Plugin: A Comparison**

The Design plugin in Anthropic's `anthropics/knowledge-work-plugins` repository has six slash commands and six skills. They differ in how they start. A command is an explicit workflow that the user invokes with a slash. A skill is domain knowledge that Claude draws on automatically whenever it is relevant.

The two lists cover matching subject areas under different names:

| Subject | Command (invoked by the user) | Skill (used automatically) | What the skill does |
|---|---|---|---|
| Critique | `/critique` | `design-critique` | Evaluates designs for usability, visual hierarchy, consistency and adherence to design principles |
| Design systems | `/design-system` | `design-system-management` | Manages design tokens, component libraries and pattern documentation |
| Copy | `/ux-copy` | `ux-writing` | Writes microcopy that is clear, concise, consistent and brand-aligned |
| Accessibility | `/accessibility` | `accessibility-review` | Audits designs and code for WCAG 2.1 AA compliance |
| Research | `/research-synthesis` | `user-research` | Plans, conducts and synthesizes user research: interviews, surveys and usability testing |
| Handoff | `/handoff` | `design-handoff` | Creates comprehensive developer handoff documentation from designs |

Two skill descriptions include details worth noting. The `user-research` skill covers planning and conducting research as well as synthesizing it, whereas the `/research-synthesis` command is described as synthesizing interviews, surveys and usability tests into actionable insights. The `accessibility-review` skill names code, not only designs, as something it audits.